A localization team checks translation files with parallel Claude workers and notices two puzzling things. Two identical prompts launched together both ran, and a later run returned old answers after the files had been edited.

Both follow from how the result journal works in Claude's Python orchestration-mode example. That journal is a local JSON file, located at the `JOURNAL_PATH` constant, which stores each subagent's result under the SHA-256 hash of its prompt. It deduplicates across runs. It does not deduplicate within a single fan-out wave, the batch of subagents dispatched together, so repeated prompts in one wave are not merged.

The old answers appear because the key covers the prompt text alone, and an unchanged prompt finds its recorded result. Deleting the journal file starts fresh. For the localization team, that means removing the file after editing translations and keeping it when resuming an interrupted run.